**Q: New to this. If I upload my campaign spreadsheet, is that enough for Claude to tell me how to split the budget?**

The spreadsheet supplies the numbers, but helpful recommendations also depend on business context. Give Claude your current metrics, your target metrics and industry benchmarks in the prompt. Claude Academy's campaign analysis example uses this wording:

```
Context: Our target ROI is 300%+. Enterprise customers have 3x higher LTV than SMB. Industry benchmark is 200-250% ROI. I can shift up to 30% of budget based on performance.
```

Here ROI is return on investment, LTV is customer lifetime value, and SMB means small and medium businesses. Replace the figures with your own goal, benchmark, segment values and limit on how much budget can move.